**We've been treating deleted sessions' disks as an archive. Bad idea before an upgrade?**

*Chatty question, sorry! Our team deletes sessions but sometimes digs output out of the old volumes later. We're on 0.15.0 of self-hosted Claude Managed Agents, Kubernetes, and about to move up.*

Get those files out before you upgrade. Upgrading from 0.16.0 or earlier on Kubernetes can permanently delete the `/workspace` volumes of sessions that were deleted or lost in a restore. While the old release is still running, do two things. First, find the affected sessions in the log of the dispatcher, the component that manages an environment's sandboxes, checking each environment in turn. Second, copy whatever you need from those sessions' volumes using your own Kubernetes tools.